**Doesn't the monthly cleanup guarantee that orphaned `media/` objects disappear?**

*A teammate told me to just wait a month and they'd be swept up.*

There's no such guarantee. In an Amazon S3 bucket used with Enterprise Frontier Safeguards (EFS, in beta), an interrupted or repeated write can leave objects under `media/` that Anthropic no longer tracks. A monthly cleanup does look for them, but it can leave them in place, and no lifecycle rule in the setup files deletes them either.

Those untracked objects stay encrypted. While a workspace uses the bucket, leave them as they are. If you can't keep them, contact your Anthropic account team, unless you're deleting the bucket's storage destination, where emptying `media/` after retention is part of the process.